On Monday, an engineer at a fitness-coaching app removed Anthropic's permissions from a retired Google Cloud bucket. On Tuesday they were back. The team's nightly infrastructure job had run in between.

The bucket was customer-owned storage for Enterprise Frontier Safeguards (EFS), the Claude Platform beta that stores a workspace's Sealed Safety Data in the customer's cloud account. Its Terraform setup file defines Anthropic's grants, and a `terraform apply` creates those grants again.

Before removing the grants, stop any pipeline from applying the file. Don't solve this by deleting the file: without it, Terraform plans to destroy everything still in the state, and `prevent_destroy` no longer stops it. With the pipeline stopped, talk to the Anthropic account team and wait for confirmation that Anthropic has stopped using the bucket. Then run a `terraform destroy` targeted at only the `google_storage_bucket_iam_member` resources.